During a screen-shared call, an engineer at an esports league has to enter a token for the link between Claude and the match-scheduling service. Last time, someone pressed Enter too early and nobody was sure what had been saved.

The commands that store connect tokens and setup tokens for a Claude Enterprise MCP tunnel all follow one shell pattern. Parentheses open a subshell, `read -rs TOKEN` takes the pasted token silently, `[ -n "$TOKEN" ]` stops an empty entry from storing anything, and `printf %s "$TOKEN"` pipes it to a command that reads `/dev/stdin`. Here it creates the Helm setup token's Secret, once any old `tunnel-setup` Secret is deleted:

```bash
(
  printf 'Setup token: '; read -rs TOKEN; echo
  [ -n "$TOKEN" ] && printf %s "$TOKEN" |
    kubectl -n mcp-tunnel create secret generic tunnel-setup \
      --from-file=setup-token=/dev/stdin
)
```

On Docker Compose, the connect token is piped to `sudo install` in the same way.